Authentication for the Activity Feed works the AWS way on Claude Platform on AWS. Instead of presenting a Compliance API key, the caller signs each request with AWS credentials in order to read events such as Access Transparency's records of Anthropic's data access. The IAM principal behind those credentials needs one specific action: `aws-external-anthropic:ListComplianceActivities`.